The `/tabular-review` skill in Anthropic's corporate-legal plugin does not produce confidence scores. Its stated view is that "A 0.73 is not information." The confidence signal comes instead from the verbatim quotes and from two cell states: `unclear`, for something that cannot be classified confidently, and `needs_review`, for a call a human must make. If a quote does not support the value in its cell, Claude is told to flag it.